After a weekend hackathon, dozens of throwaway runs of a trivia-question generator clutter a student team's account. One member wants them gone entirely. Another wonders whether the conversation or the sandbox that the tools ran in could be recovered afterwards.

Claude Managed Agents has a delete operation for sessions, typically run from a shell with the `ant` CLI:

```sh
ant beta:sessions delete --session-id "$SID"
```

Deletion is permanent, and it takes more than the session record. The event history, the container (the isolated compute instance where the agent's tools execute) and the checkpoints are all removed too. The team should therefore save anything worth keeping first. For a run they may want to read again, `ant beta:sessions archive --session-id "$SID"` makes it read-only instead, though archiving is also irreversible.